**Q: How far can I trust a cancel-by date that Renewal Watcher computes?**

Treat it as unverified until an attorney has checked it. The README for Renewal Watcher, the contract-renewal Managed Agent template in Anthropic's anthropics/claude-for-legal repository, warns that cancel-by dates and renewal terms pulled from contract metadata can be wrong. Metadata in a CLM (contract lifecycle management system) drifts from the executed documents in three ways that the README names: amendments get signed and not re-ingested, effective dates vary from signature dates, and auto-renewal mechanics are sometimes mis-tagged. Before anyone relies on a computed deadline for a termination or renewal decision, the README says, a licensed attorney verifies it against the signed agreement and any amendments.